**Remove it and redo it? Check the risks**

Wiping an attestation in order to record a fresh one can fail at the second step, because claude.ai's Security posture page does not always let you attest on the same control again. By then an attestation that was in effect has ended, and its comment is permanently gone, whether or not it was visible to you. These are the effects of **Clear attestation**.